**A colleague says the bash tool only works on certain Claude models and isn't offered on Google Cloud or Foundry. True?**

Neither claim holds. The bash tool, which lets Claude request shell commands for your application to run, is available on all models through the Messages API. These platforms support it:

- Claude API
- Amazon Bedrock
- Amazon Bedrock (bedrock-runtime)
- Claude Platform on AWS
- Claude Models on Google Cloud (Anthropic managed)
- Claude Models on Google Cloud (Google managed)
- Microsoft Foundry

Both Google Cloud variants are on that list, as is Microsoft Foundry. The current tool version is `bash_20250124`, declared in a request's `tools` list as `{"type": "bash_20250124", "name": "bash"}`.